**From driver instance to running agent, with guaranteed cleanup**

Handing a desktop task to Claude from TypeScript takes four moves with the beta computer toolset: build the driver, list it under `tools`, consume messages with `for await`, and close it in `finally`. The loop comes from `client.beta.messages.toolRunner`.

```typescript
try {
  const runner = client.beta.messages.toolRunner({
    model: "claude-opus-5-6",
    max_tokens: 1024,
    tools: [desktop],
    messages: [{ role: "user", content: "Open the text editor." }]
  });
  for await (const message of runner) console.log(message);
} finally {
  await desktop.close();
}
```

Here `desktop` is your `BetaAbstractComputerToolset20260801` subclass instance. With `type` and `key` implemented and not disabled in `configs`, construct it with `confirm`; ``(ctx) => askUser(`Allow the "${ctx.member}" tool?`)`` prompts a person for each call through your own `askUser`. Outside a throwaway machine, go through the toolset's safety steps first.